**Where does the `clid_...` value come from?**

*How do I register my app so Claude for Foundation Models can use App Attest?*

For this beta Swift package, you need your Apple Developer Team ID and the admin role in your Claude Console organization.

1. In Xcode, open **Signing & Capabilities** for the app target and add **App Attest**.
2. Visit `platform.claude.com/keys/app-integrations` and click **Create app integration**.
3. Provide a name and pick the workspace to bill.
4. Fill in the Team ID and at least one bundle ID, with a maximum of 32, then create the integration.
5. Copy the client ID from its **Overview** tab.

Pass that ID in your app:

```swift
ClaudeLanguageModel(name: .sonnet5, auth: .appAttest(clientID: "clid_..."))
```